**Choosing where to get claude.ai project IDs for project tags**

The project tag endpoints, which set tags on claude.ai projects, are in beta and use the beta header `ce-project-tags-2026-10-09`. Requests identify a project by its ID. Projects come in two kinds, classic projects and projects in the new projects experience. When you need a classic project's ID, or many IDs at once, three sources can supply them. Pick by the access you hold and the projects you must cover.

*Choose Export CSV if you hold a claude.ai role that can view spend by project.* The export is on the spend by project or tag page under Organization settings. Group by project and read the Project ID column. Both kinds of project appear, but only those with spend in the period you select, which reaches back at most 30 days.

*Choose the Claude Enterprise Analytics API if you want projects that were active in a period.* The Analytics API must be turned on, and the key needs the `read:analytics` scope. Get Chat Project Usage covers classic projects, where activity means chat activity. `GET /v1/organizations/analytics/projects` covers the new projects experience. Either one returns the ID in `project_id`.

*Choose List projects in the Compliance API if the list has to be complete.* It returns every project, including deleted classic projects and projects that nobody has used, with the ID in `id`. The Compliance API must be on, and the key needs `read:compliance_user_data`.

The deciding question is usually whether idle projects matter. A project that nobody has touched has neither spend nor activity, so only List projects will return it.

When none of these routes yields a classic project's ID, the API is not the only way to tag it. A person who can edit that project can add the tag in claude.ai.